Yuki is on call for a Ruby product that sends requests to Claude for many customers. Some requests get refused for billing reasons, and her alerting lumps them together with every other failure.

Version 2.10.0 of the Anthropic Ruby SDK, released on 2026-11-17, added error codes that tell these cases apart: `contract_spend_limit_reached` on messages, `user_profile_billing_not_authorized`, and codes for linked billing refusals. She can read the code with `#error_code` on `APIStatusError`, a method added in 2.5.0, and route billing refusals to a separate alert.

The release also added support for the `billing_policy` request parameter, which was in beta. For teams that use external keys, 2.10.0 added webhook events for external key failure and recovery, so Yuki can be told when a key fails and again when it recovers.